A free account created at my.we.inc and a single sign-in are what a person needs to start building websites from a Claude chat. There is no charge for making a site or for changing it, and nothing goes live until Claude has asked first, according to the Claude marketplace listing. The account and these terms belong to WeInc, the connector that puts real websites on the internet from Claude.